**Q: I've never used QuickBooks. I assume I have to sign up and configure everything on my own before Claude can help?**

A: You don't have to. For people new to QuickBooks, the QuickBooks in Claude plugin can walk you through creating an account in minutes. After that, it helps you connect your bank accounts and cards, and it helps bring in sales from systems such as Shopify, PayPal, Stripe, and Square. Someone who takes payments through Square, for instance, could create the account, link a business card, and then bring in those sales with the plugin's help. Anthropic launched the plugin, built in partnership with Intuit, on December 8, 2026.